# Worked example: an MCP tunnel with manually supplied credentials

Priya runs an inventory MCP server on an internal host and wants a Claude agent to reach it through an MCP tunnel, a Claude Platform feature in research preview. Her work falls in two places: the Claude Console, and her own network, where the tunnel stack will run under Docker Compose. Helm is the other deployment option.

In the **Create tunnel** dialog, Priya considers the **Set up programmatic access** toggle, which would let the stack obtain its credentials through Workload Identity Federation. That toggle is off by default, and it shows up only for roles able to manage federation rules. Any other role gets a notice in its place and goes down the manual path. Her organization has no OIDC issuer registered, so she skips the step, which is a fully supported way to proceed.

After she clicks **Create tunnel**, the detail page opens and nothing is connected yet. She notes the `tnl_...` ID and the domain, then gathers the two items specific to the manual path:

1. **The tunnel token.** She clicks the eye icon next to **Token** and stores the value as a secret.
2. **A CA certificate.** She generates it herself and registers it on the tunnel.

Back in her network, she follows the **Without programmatic access** tab of the Docker Compose deploy guide (the Helm guide has the same tab). She supplies the token and her server certificate to the stack as secrets and starts it. With the CA certificate registered and the stack dialed in with the token, connectivity is established.

One Console task remains: she attaches the inventory server to her agent as an upstream MCP server.